An interactive dashboard that needs no server and opens straight in a web browser is what the build-dashboard skill produces. Charts, filters, tables and professional styling all arrive inside one self-contained HTML file. A user asks for it by typing `/build-dashboard <description of dashboard> [data source]`, where the bracketed part is optional. The skill ships with Anthropic's Data Analyst plugin (`data`), kept on GitHub in anthropics/knowledge-work-plugins.